Booz Allen took part in Anthropic's earlier limited-access program for Claude Mythos models. One of its analysts, working with Claude Mythos Preview, reviewed eight production systems across 138 repositories in twelve days. Booz Allen says that a review at that scale would otherwise have taken several months with a larger team. Anthropic reported the result in its announcement of November 30, 2026.